**Late result (async tools, Claude API)**

A late result is a tool output sent after a custom tool call was first answered with `"status": "running"`. The application puts a `tool_result` block in its next `user` message and sets `tool_use_id` to the ID of the original call. When that output is the final one, `status` can be omitted. This message answers Claude's wait call (`toolu_02`) and also delivers the final output of `toolu_01`:

```json
{
  "role": "user",
  "content": [
    { "type": "tool_result", "tool_use_id": "toolu_02", "content": "A result arrived." },
    { "type": "tool_result", "tool_use_id": "toolu_01", "content": "227 passed, 1 failed: test_login" }
  ]
}
```